**When the `tool_use` block starts for a streamed strict call**

The `tool_use` block is the content block in which the Claude API delivers a tool call. For a streamed call to a strict tool, meaning one defined with `strict: true`, the block starts when its first input is ready. That input may turn out to be the entire call, delivered when the call ends, or the first of several parameters that arrive one at a time.